**Reusing Claude Fable 5.2 migration work for a Claude Mythos upgrade**

Engineers who already moved code from Claude Fable 5 to Claude Fable 5.2 have four fixes that transfer directly. They removed forced `tool_choice` because it returns a 400 error. They stopped editing earlier turns so thinking blocks stay valid. They declared `computer_toolset_20260801` in place of `computer_20251124`, which fails outside Amazon Bedrock. They also limited the beta advisor tool's advisor to `claude-fable-5-2` or `claude-mythos-5-2`. The same four apply as written in going from Claude Mythos 5 to Claude Mythos 5.2, which only verified organizations can use.